**The five region states of customer-owned storage on Google Cloud's Agent Platform**

Customer-owned storage is the control that sets your own Cloud Storage bucket, region by region, for a Google Cloud project that uses Claude on Google Cloud's Agent Platform. The Claude API reports on it through Get Google-Managed Project Data Controls, a beta endpoint that needs `google-managed-data-controls-2026-09-01` in the `anthropic-beta` header.

When the `storage` control in the response is enabled, it holds a map named `status`. The keys are region codes, and each value is an object whose `type` names one of five states.

- `not_configured`: the region has no bucket set.
- `pending`: the region is verifying the bucket that was configured. The `failed_checks` array holds whatever the latest reported attempt failed, and it is empty when no check has failed.
- `active`: the configured bucket passed verification, and the region applies it. This state includes `validated_at`. Here `failed_checks` describes the latest reported daily verification and is empty when that verification passed.
- `failed`: the region gave up retrying before the configured bucket passed. `failed_checks` lists what the last reported attempt failed. Sending the region a bucket again restarts verification, and the same bucket is accepted.
- `suspended`: Anthropic has withdrawn or paused its approval of customer-owned storage for this project, so the region does not apply the control.

Only `pending`, `active` and `failed` carry `failed_checks`, and the array refers to a different verification in each of them.

The set of keys in the map is not fixed. A region that your organization is not offered may have no entry at all, and Anthropic may add regions.